About 20 sessions tailored to departments, twice-weekly office hours, round-the-clock on-call help from AI engineering and data staff, and a livestream lasting a full day made up Cyera's investment in training its employees. Executive support mattered too: VP of AI Steve Klementowski used several all-hands meetings to explain the reasons and timing so that everyone was prepared. He named these two factors as what made the company's adoption of Claude Cowork successful.